**Looking for an off switch**

A workspace administrator at a publishing house hears that cost-code labeling is already enabled for the company's Claude Enterprise organization. Nobody asked for it, and he searches the settings for a way to disable it.

Project tags are on automatically for eligible Enterprise organizations, with no setting to turn on, but they don't change anything until an Owner creates a tag. If no one clicks "Create tag," nothing differs for users. To have project tags turned off, the organization contacts its account team.

Some organizations don't have them at all: those with a HIPAA configuration, customer-managed encryption keys (CMEK), zero data retention (including ZDR for Claude Code), minimal data retention, FERPA, Access Transparency or data stored outside the US, and those routing Claude Desktop through their own model provider.